If Claude Desktop on 3P discards a Microsoft Foundry gateway URL that came from a bootstrap server, compare the URL's origin with that of `bootstrapUrl`. A mismatch causes the app to drop the delivered value unless `bootstrapOidc` is set. Supplying the URL through the Enterprise Admin Console, an MDM profile or the local configuration file avoids the check. This restriction is called origin pinning, and it applies to the key `inferenceFoundryBaseUrl`.